A product director has a legacy customer website that gets promised a rewrite every year and never gets the staff. She has heard of one-person rebuilds with coding agents and wants to know whether any of them reached real customers.

Anthropic's customer story on Capitec, the South African bank, reports one that did. Capitec made internet banking one of six AI experiments for 2026, on the condition that a single engineer would rebuild it with Claude Code. The engineer had never seen the codebase. He attached the repository to Claude Code, chose a framework, and decided to retire the old internet banking APIs in favor of the app's more modern backend. The build reached staff pilot in four months. Release took more people: six engineers hardened it, and according to the story, internet banking went to production in November 2026.